Anthropic offers Enterprise Frontier Safeguards (EFS) as a beta, under the agreement an organization has with Anthropic. Examples of the terms involved are the Commercial Terms of Service, the Service Specific Terms, and the Internal use only terms. EFS keeps stored Claude prompts and responses in the organization's own cloud account.